Subdomains count separately when a parent organization verifies email domains for the Compliance API Activity Feed. Verification controls whether the feed records account-level activities, which belong to a member's account rather than to one organization. Verifying `example.com` does not cover `eu.example.com`, so the subdomain needs a verification of its own. Recording for a domain starts when it is verified, and the feed does not backfill what happened earlier.